**Can system context ride along with my tool result?**

*My agent paused for a tool, and while handling the call I learned something it should treat as a system instruction. How do I get both across?*

Put them in a single request, with the tool result event first and the `system.message` after it. That ordering is what Claude Managed Agents (beta) requires while a session sits idle with a `requires_action` stop reason, meaning tool events are waiting on you. Sessions with async tools, where the agent calls tools from scripts it writes, have a second option in that state: a `user.message` followed by a `system.message`. Either way, the agent's primary model must support mid-conversation system messages, or the API rejects the event regardless of order.